Readers of the draft MCP (Model Context Protocol) specification pages for Roots, Sampling and Logging are told right below the title that the feature is deprecated. The notice promises full functionality in every specification version released within one year of the deprecating release, and says each such version keeps supporting the feature for one year after its own release. That per-version support assumes a one-year-per-version policy proposed in a separate SEP. The notice is the `<Warning>` deprecation block specified by SEP-2577, the Final proposal created 2026-04-14.